With five experiments on her list and a seminar in ten minutes, ecologist Rosa assumes that she must write five separate critiques before Claude can revise them. She postpones the job.

Lesson 15 of AI Fluency for Scientists (beta) on Claude Academy shows a shorter route. In its exercise, the learner gives specific feedback on just one item, the weakest experiment and what is wrong with it, and adds: "Based on this feedback, give me some recommended improvements to all the experiments."

The lesson then asks learners to notice that Claude improved several experiments, not only the one that was criticized. Its explanation is hedged: Claude probably tried to generalize the feedback so that it could apply to the others too. Rosa can write one careful critique, ask for changes across the list, and read which experiments were affected.